**`GET /api/dashboards/uid/{uid}` in Grafana**

`GET /api/dashboards/uid/{uid}` fetches one Grafana dashboard by its UID. The grafana-api skill reference in Anthropic's claude-tag-plugins repository describes a response with two parts: `.dashboard` holds the full dashboard JSON, and `.meta` holds the folder, permissions and version. Sending `DELETE` to the same path deletes that dashboard.

```
GET /api/dashboards/uid/{uid}
DELETE /api/dashboards/uid/{uid}
```